Noah is planning an assistant for a bookstore app that should greet each reader already knowing their favorite genres. Memory in Claude Managed Agents (public beta; the API may change before general availability) covers this in four steps.

First, he creates a memory store, a persistent set of files, for the reader; the Anthropic Python SDK method is `client.beta.memory_stores.create`. Second, he attaches it to each session through `resources`. Third, he lets Claude read and write files under `/mnt/memory/` as it learns new preferences. Fourth, he inspects those files from the app through the Memory API, for example with `client.beta.memory_stores.memories.list`.

To pick the right store when someone returns, Noah's app maps its own user IDs to memory store IDs. He can also seed stores from existing customer data and add shared read-only stores for brand-wide knowledge.